**Q: Did Smartsheet see any uses of its Claude connector that surprised the team?**

One surfaced on its own, from inside the company. Smartsheet's corporate social responsibility team used the Smartsheet MCP Connector, which lets people view, create and manage Smartsheet work from a Claude conversation, to evaluate 3,200+ nonprofit applications in under an hour.

Nobody had planned for that use case. According to Anthropic's Smartsheet case study, it appeared within days of the connector's early access launch, and the case study lists it among the outcomes of the deployment.